Picture a code-review assistant that sets `temperature`, `top_p` and `top_k` and displays Claude's reasoning on screen. Once migrated to Claude Opus 4.7 or Claude Opus 4.8, its requests no longer carry those three parameters. They gain `thinking.display: "summarized"`, which restores thinking summarization, because users see the reasoning. Since the work is coding, `xhigh` is the suggested starting value for `output_config.effort`. The `claude-api` Agent Skill handles these points through its `/claude-api migrate` subcommand.